A law librarian is asked by the firm's partners whether the big legal-information providers had begun adopting AI models in 2023. One documented case is LexisNexis Legal & Professional. In its August 23, 2023 announcement of Claude 2 on Amazon Bedrock, Anthropic described LexisNexis as a leading global provider of information and analytics, serving customers in more than 150 countries across law firms, corporate, government and academic markets, and committed to responsibly developing AI solutions with human oversight. Anthropic said that Claude 2 via Amazon Bedrock would help power LexisNexis' legal AI capabilities. Amazon Bedrock is a fully managed service that gives businesses API access to foundation models. The librarian should note that the statement looked ahead: Claude 2 "will help power" those capabilities.